**Which data processing document covers Claude for Work and the Claude API?**

A business using a commercial Anthropic product, such as the Claude API or Claude for Work, may want to know where its data processing terms come from. The place to look is Anthropic's Commercial Terms of Service, which automatically include the Data Processing Addendum, abbreviated DPA. This describes commercial products only, and it does not describe access to Claude through a third-party platform or service provider, where the third party's terms of service govern.